Checking a Claude API prompt for stale, duplicated or contradictory instructions does not have to involve a paid run. The prompt can simply be read against a reference, with no files edited, no complete report written and no diff generated. That reference is the set of pattern tables, together with the keep list, in the `prompt-audit` subcommand of the `/claude-api` skill. The subcommand also has billed checks, and this read-only use during latency work skips them.